Two mistakes around outcomes cause a 400 when creating a session in Claude Managed Agents (beta): defining more than one outcome in the seeding list, and defining an outcome with no `rubric`. The correct form is a single outcome event, carrying its `rubric`, placed in `initial_events` on the create request. Acceptance conditions are the same as for a session that already exists. The event type to use is `user.define_outcome`.